Lucía runs events for a trade association and is building her first skill for Claude. She has filled in the short block at the top of the file that gives the name and summary, and she now wonders where the real directions go and what format they need.

According to Anthropic's "The Complete Guide to Building Skills for Claude," the actual instructions belong in the same `SKILL.md` file, after the YAML frontmatter, and they are written in Markdown. The frontmatter is the block between the `---` lines, and Claude uses it to decide whether to load the skill. The instructions begin below the closing `---`:

```markdown
---
name: your-skill
description: [...]
---

# Your Skill Name

## Instructions
```

Lucía therefore keeps the YAML block first and writes her steps under Markdown headings beneath it.